A C# service that drafts construction bids already continues answers that hit the output cap. Now some very long bids stop because time ran out, and the developer has started writing a second continuation routine.

That routine is unnecessary under Resumable Messages (beta, header `resumption-2026-10-08`). When a Claude API response has `stop_reason: "server_timeout"` and carries a resumption token, the value that lets a later request continue the turn, it is resumed exactly like a `max_tokens` stop. One code path serves both.

The branch that the service does need is for stops without a token. At `max_tokens`, `server_timeout` or `pause_turn`, such a stop has a `resumption` field of type `unavailable` inside `stop_details`. The C# and Go SDKs name these `Resumption` and `StopDetails`, while the Java and PHP SDKs use `stopDetails`.